**Why the proxy sees IP addresses in `CONNECT`**

A forward proxy in front of a Claude apps gateway may receive `CONNECT` requests for IP addresses rather than identity provider hostnames, because the gateway does the name resolution before asking. Its rules need to permit the issuer's IP address and that of each host listed in the discovery document. Upstreams, telemetry, Google group lookups and similar outbound requests need permission as well. This applies when `oidc.use_proxy: true` is set, on v2.1.227 or later; proxy-only egress is a mode that passes hostnames without resolving them.